A game studio's tools programmer generates long passages of character dialogue and wants the text produced at a higher rate of tokens per second.

The Claude API has an optional `speed` parameter for this, which appears in a request's `params` on the beta Message Batches endpoint (`POST /v1/messages/batches`). It sets the inference speed mode and accepts `"standard"` or `"fast"`. Choosing `"fast"` enables high output-tokens-per-second inference:

```json
{"speed": "fast"}
```

One condition depends on the model. Some models require the `fast-mode-2026-02-01` beta header when `speed` is `"fast"`, so for those the programmer also sends:

```
anthropic-beta: fast-mode-2026-02-01
```

Before running the job, he checks whether his chosen model is one that needs this header.